Opening the Chat SDK × Claude Managed Agents quickstart to visitors beyond localhost calls for two changes first, according to its `skill.md`. One limits the session routes to whichever user was resolved, for example by storing the user ID in session `metadata` when the session is created and having both `listSessions` and `ownedSession` filter on it. The other makes identity real by plugging in an actual session lookup, with NextAuth, Clerk and a session cookie named as options. That lookup takes the place of the demo's `getUser` in `src/bot.ts`.